**Q: We have well over a hundred workspaces and create more every month. How do I get one OpenTelemetry destination to cover nearly all of them with Anthropic's Terraform provider?**

A: Use `all` or `exclude` in the `workspaces` argument of `anthropic_telemetry_destination`. The `all` option covers every current and future workspace. The `exclude` option does the same but skips the workspaces you list. On Claude Platform on AWS, both options apply to every Region.

Listing each workspace you want won't work at your size, because a configuration can list at most 100 workspaces. To cover more than that, choose `all`, or choose `exclude` and list only the workspaces to leave out. Covering everything looks like this:

```terraform
workspaces = { all = {} }
```